# Questions and answers: when Claude for Outlook falls short of what you asked

**Why does Claude stop when I click on another email?**
Pin the Claude pane in Outlook, and do so before you send the request.

**Claude handles the email I have open, but triage and search do nothing. What is wrong?**
Triage, search, and free/busy lookups look beyond the open email. When those are the only features that fail, access to your mailbox may still be awaiting approval.

**What if it cannot read attachments or edit my open draft either?**
That wider failure has three causes to check: an old version of Chrome or Microsoft Edge, an old WebView2 Runtime (the component Outlook on Windows uses to show add-ins), or a content blocker.

**I use Outlook on the web. Which browser versions cause trouble?**
Chrome or Microsoft Edge at version 137 or earlier may leave Claude for Outlook unable to search, read attachments, or change an open draft. Install the latest version of the browser and restart it. If updating is out of your hands, ask your IT administrator.

**My company connects through a third-party platform, and messages fail or the model menu is gone. Is Outlook different from the other Office apps?**
Yes. On a third-party platform, Outlook supports fewer models than Excel, PowerPoint, and Word do, so model support is the thing to look into for those two symptoms.